**True or false: five beliefs about Claude API refusals**

These statements concern the Claude Messages API on models that support refusal responses, such as `claude-sonnet-5-6`. A refusal is a 200 response with `stop_reason: "refusal"`, and fallback means retrying the request on a different model.

**"An empty refusal is free as far as rate limits go."** False. A request refused before any output has empty `content` and nothing worth keeping, yet it counts against rate limits, as does one refused midway.

**"Every decline triggers fallback."** False. A safety classifier's refusal does, except that server-side fallback skips excluded categories. No fallback follows when Claude declines in ordinary text on a 200, when input or copyright validation returns a 400, or when a rate limit, overload, or server error returns 429, 529, or 500.

**"Resending the identical request to the same model usually fails again."** True. Appending new turns to a history that still contains the declined turn usually draws another refusal too.

**"One user message means at most one refusal."** False. An agent and its subagents can each be refused within a single user turn, so retries need a budget for each request.

**"A refused batch request is listed among the errors."** False. Its `result.type` is `"succeeded"`, and the message inside has `stop_reason: "refusal"` with the usual `stop_details` object. Batches don't accept `fallbacks`. With a `server-side-fallback` beta, batch creation fails with a 400 error naming the request, and without one, that request comes back as an errored result.